**Comparing two advisor models safely**

A team that wants to test two advising models against each other on the Claude API should give each one its own conversations instead of alternating within a single history. Alternating would change the `model` of the advisor mid-conversation, an edit to `tools` that invalidates the thinking blocks accumulated so far. Removing the advisor or adjusting its `caching` has that effect too. The recommended pattern for the beta advisor tool follows from this: choose `caching` one time, and change or remove the advisor only in new conversations.